The manual loop is how Rust code runs Claude's tool use. In that approach your program handles tool calls, tool results and conversation management itself. It is the required route because Claude's Rust SDK has no tool runner, the beta helper that automates this work in Python, TypeScript, C#, Go, Java, PHP and Ruby. With no runner in the SDK, there is also no streaming tool runner for Rust to enable.